**Q: Control run of the Agent Proxy egress script on a throwaway Linux VM. Do I have to remove the egress rule first?**

You can leave the rule in place and run `egress-check.sh` as root. The runner egress rule, which restricts what Claude Code self-hosted runners can reach when they use the self-hosted Agent Proxy (public beta), lets root through. A root run on the throwaway VM therefore counts as the control run outside the rule.

Keep the outbound rules of any firewall outside the VM off that throwaway VM, so that only the egress rule blocks traffic. Expect `FAIL` on lines ending in `connects` or `answers` in this run. The test under the rule comes afterward and uses the runner unit's settings, including `User=claude`.